A newly hired investigations manager can't say where claims are stored. When she finally reaches the IT group, they tell her that no direct access will be granted for now.

Neither obstacle stops the LOAD-CLAIMS guide of the fraud-detection skill in anthropics/healthcare. For "I don't know," Claude asks: "What do your analysts open when they need to look at a claim?" That tool's connection is the way in. If that yields nothing, the next question is: "Who on your data/IT side owns the claims warehouse? Can we loop them in?"

When direct access is refused, Claude asks for a one-time extract: about 6 months of professional and institutional claims with member IDs, delivered as CSV or Parquet to a path it can read. The guide considers that enough to build the mapping, and production access can follow.